# Scenario: one new hire, five actors in the Compliance API Activity Feed

Suppose an engineer joins an organization on a Monday. The Activity Feed labels each step with an `actor` object, and the `actor.type` value determines the fields inside it.

1. **Okta pushes a change.** It arrives through SCIM directory sync, so the actor is `scim_directory_sync_actor`. The object holds `workos_event_id`, `directory_id`, and `idp_connection_type`, which is nullable and takes values such as `OktaSCIMV2` or `AzureSCIMV2`. Microsoft Entra ID and JumpCloud changes use this actor type as well.
2. **An admin manages a workspace with an Admin API key.** Managing users, invites, workspaces, or API keys this way is logged as `admin_api_key_actor`, with `admin_api_key_id`, `ip_address`, and `user_agent`.
3. **The engineer starts to sign in.** The `sso_login_initiated` activity happens before sign-in completes, so it has `unauthenticated_user_actor` with `unauthenticated_email_address`, `ip_address`, and `user_agent`.
4. **The engineer creates a chat.** A signed-in claude.ai or Claude Console user appears as `user_actor`, with `email_address`, `user_id`, `ip_address`, and `user_agent`. Processes that Anthropic runs on the user's behalf can carry the same type.
5. **The admin reads the feed with an Admin API key.** This is a Compliance API call, so the actor is `api_actor` with `api_key_id`, `ip_address`, and `user_agent`. A Compliance Access Key would produce the same type, and so do Claude API requests made with a customer-issued API key.

Steps 2 and 5 involve the same kind of key yet yield different actor types and different ID fields. Code that lists everything done with keys must read both `admin_api_key_id` and `api_key_id`. Steps 3 and 4 involve the same person, with the email address under a different field name in each.